A science journalist on deadline needed to learn which studies on urban heat had drawn the most attention in recent years, and he had no reference librarian to call.

The OpenAlex connector for Claude is described for this kind of request. OpenAlex is a free, open index of scholarly research, and its marketplace listing says that with the connector "Claude can search the literature the way a librarian would." The listing gives three examples of what to ask for: the most-cited papers on a topic since a given year, recent open-access reviews, or everything a lab has published. The journalist can name his topic and a starting year and ask for the most-cited papers, then request recent open-access reviews, then ask for the full output of a lab whose name keeps appearing.